A diff tagged *needs an eval* in a Claude API cost report is waiting on a way to check quality, since a tradeoff such as dropping a model tier changes what the model can do. The minimal recipe inside `/claude-api cost-optimize` is one way to get an eval. For something fuller that satisfies this prerequisite, the command to run is `/claude-api build-eval`.